**Authenticating a call to Jira Cloud**

To authenticate against the Jira Cloud REST API, send Basic authorization made from an email and an API token: `Authorization: Basic <base64(email:api_token)>`. There is no need to encode it by hand, because `curl -u` builds that header. Add `Accept: application/json` each time, and `Content-Type: application/json` whenever a body is sent. The target is your own site URL, for example `https://your-domain.atlassian.net`, written as `${JIRA_BASE}`. These conventions open the endpoint reference in the `jira-api` skill of the Jira plugin, which Anthropic publishes in the anthropics/claude-tag-plugins repository on GitHub.